An adjusting journal entry to the general ledger (GL) or subledger is the remedy for some reconciling items. Bank fees, wire charges and returned item fees that were never recorded need one, and so does unrecorded interest income or expense from a bank or lender. The same applies to wrong amounts, wrong accounts and duplicates, to transactions present in one system but absent from the other, and to classification errors. In Anthropic's finance plugin (anthropics/knowledge-work-plugins), the `reconciliation` skill labels this group Category 2, Adjustments Required.